**Self-check: waiting for a Claude batch and printing its output in Java**

These four questions concern the Message Batches API, which processes Messages API requests asynchronously. In each, `client` is an initialized Java SDK client and `batch` is the `MessageBatch` returned at creation.

**1. Is `batch.processingStatus() == MessageBatch.ProcessingStatus.ENDED` the right test?**
It is not. The status type is a class rather than a Java enum, and the comparison has to be `batch.processingStatus().equals(MessageBatch.ProcessingStatus.ENDED)`.

**2. What belongs in the body of the polling loop?**
Two statements do: a pause and a refresh.

```java
while (!batch.processingStatus().equals(MessageBatch.ProcessingStatus.ENDED)) {
    Thread.sleep(60_000);
    batch = client.messages().batches().retrieve(batch.id());
}
```

Afterwards, `batch.requestCounts().succeeded()` gives the tally of successful requests.

**3. Which call delivers the results, and in what type?**
The call is `resultsStreaming(batch.id())`, and it returns a `StreamResponse<MessageBatchIndividualResponse>`. It is opened with try-with-resources and walked with `results.stream().forEach(...)`.

**4. How do you reach the generated text, or the reason for a failure?**
For text, go from `succeeded()` to `message().content()`, then through each content block's `text()` to `text.text()`. For a failure, go from `errored()` to `failed.error().error()`.

```java
import com.anthropic.core.http.StreamResponse;
import com.anthropic.models.messages.batches.MessageBatchIndividualResponse;

try (StreamResponse<MessageBatchIndividualResponse> results =
        client.messages().batches().resultsStreaming(batch.id())) {
    results.stream().forEach(response -> {
        String id = response.customId();
        response.result().succeeded().ifPresent(ok ->
            ok.message().content().forEach(block ->
                block.text().ifPresent(text -> System.out.println(id + " -> " + text.text()))));
        response.result().errored().ifPresent(failed ->
            System.err.println(id + " failed: " + failed.error().error()));
    });
}
```

The snippet covers two of the four outcomes. A complete reader also checks `canceled()` and `expired()`, and resubmits the requests that expired.